To start an agent the moment an email arrives, a PR opens or a customer signs up, the founder's application does the triggering. Its own webhook handler calls the Claude Managed Agents API, through `deployments/run` or by creating a session. The webhooks that Claude Managed Agents provides flow the opposite way, carrying session lifecycle notifications out to the app. This is the mapping for event-driven cadence in the interview guide of Anthropic's launch-your-agent skill.